**Ruby SDK, Claude responded, want just the words on stdout. How?**

Walk through `message.content` and print the text blocks. A response in the Anthropic Ruby SDK is made up of content blocks, so the code checks each block's class before reading `text` from it:

```ruby
message.content.each do |block|
  puts block.text if block.is_a?(Anthropic::Models::TextBlock)
end
```

`message` is whatever `client.messages.create(...)` returned. The `is_a?` guard limits the output to instances of `Anthropic::Models::TextBlock` and skips any other block. Mind the namespace when typing it: the text block class sits under the plural `Anthropic::Models`, while the model constant `Anthropic::Model::CLAUDE_OPUS_5_6` sits under the singular `Anthropic::Model`.